The settings file of a self-hosted Claude Managed Agents server is a single YAML document whose location follows the deployment type:

- **Docker Compose:** `compose.config.yaml`, in the extracted archive beside `docker-compose.yml`.
- **Kubernetes:** the `server.config` value of the server Helm chart, which you edit in your values file.

For notes on the common keys, open `cma-server.example.yaml`, which sits at the top of the archive.